On a modest shared build server, Olu runs an agent that reviews a large repository by sending many helper agents out in parallel. He wants fewer of them working at the same moment and was about to write his own queue to hold them back.

The Claude Agent SDK for TypeScript already has a limit for this. Version 0.3.217 added a cap on concurrently running subagents, the helper agents that a main agent starts. The default is 20, and the environment variable `CLAUDE_CODE_MAX_CONCURRENT_SUBAGENTS` overrides it. To allow only five at once, Olu sets:

```bash
export CLAUDE_CODE_MAX_CONCURRENT_SUBAGENTS=5
```

This variable governs how many subagents run together. How deeply they nest is a separate limit, controlled by `CLAUDE_CODE_MAX_SUBAGENT_SPAWN_DEPTH`.